**Q: Our tenant admin turned Claude Desktop off in Claude for Government. I own an organization that needs it, so I flipped it on in our Config. Shouldn't my more specific setting override theirs?**

It can't in this case. **Claude Desktop** is a product switch, a kind of Config setting that turns a whole product on or off. Once an administrator turns the product off at any level that applies to a person, turning it on at a lower level has no effect for that person.

The tenant level sits above your organization and applies to your members, so the tenant's off stands. The rule that the most specific level wins belongs to simple value settings, not product switches. The change has to happen at the level that turned the product off, which here means your tenant administrator.